**Say a teacher wants one question changed on the Group B worksheet after the differentiated lesson is delivered. Would Claude open that Word file and edit it?**

Claude would leave the Word file alone. For revisions on its Word path, the k12-lesson-differentiation skill in the anthropics/k12-teacher-skills repository tells Claude never to edit a generated document directly. The change goes into `differentiation.json` (the skill's step 5d), and then Claude reruns the same command used for the first render:

```bash
bash scripts/render_all.sh differentiation.json "$OUTPUT_DIR"
```

Every document re-renders, which the skill describes as instant, so `worksheet_group_b.docx` is regenerated along with the teacher plan and the other two worksheets.